When a customer writes in about a purchase, a fitting answer needs the order details and that person's past dealings with the business. Claude can read the email, pull up the order and history from tools such as Gmail, HubSpot, Shopify, Stripe, Atlassian and Zoho Desk, and write a draft reply suited to the case. The skill responsible is ticket-deflector, one of the task-specific instruction sets in the Small Business plugin for Claude's Pro, Max, Ultra, Team and Enterprise plans.